Amara is porting a bulk-results downloader from her company's AWS environment to Google Cloud. The AWS version names the workspace in a header, and she is looking for the matching spot in the new request.

Both versions call Retrieve Message Batch results, which streams a Message Batch's results as a `.jsonl` file, but the examples place the workspace differently. Claude Platform on AWS takes it in the `anthropic-workspace-id` header:

```bash
-H "anthropic-workspace-id: $ANTHROPIC_AWS_WORKSPACE_ID"
```

Google Cloud (Anthropic managed) takes both the project and the workspace in the URL path, ahead of `/invoke/`:

```bash
curl https://claude.googleapis.com/v1/projects/$ANTHROPIC_GOOGLE_CLOUD_PROJECT/locations/global/workspaces/$ANTHROPIC_GOOGLE_CLOUD_WORKSPACE_ID/invoke/v1/messages/batches/$MESSAGE_BATCH_ID/results \
    -H 'anthropic-version: 2026-10-21' \
    -H "Authorization: Bearer $(gcloud auth application-default print-access-token)"
```

The Google Cloud example sends no workspace header. Amara therefore builds the URL from her Google Cloud project and workspace ID, and swaps the AWS SigV4 signing options for the `gcloud` bearer token.